**Redacted thinking blocks and thinking blocks at a glance**

A thinking block and a redacted thinking block are the two kinds of reasoning block that can appear in a Claude API response when thinking, Claude's reasoning before an answer, is in use. These blocks come with summaries and signatures, they can be streamed, and an application can send them back to the API. Producing the summary costs nothing, while the full thinking is billed as output tokens. A block that is sent back and remains in the context is billed as input at the full thinking's length, not the summary's. One that the API strips or drops is not billed.